**Design note: what is shared and what is per customer in a shopping assistant on Claude Managed Agents**

**Goal.** Returning customers should not have to restate their size, budget or the materials they avoid. Memory in Claude Managed Agents (public beta as of April 24, 2026; the API may change) covers this: Claude records relevant notes while a session runs, and finds them again on that customer's next visit.

**Shared objects.** Each session requires two things. The *agent* is the model, system prompt and tools; the *environment* is the container that the agent runs in. Neither needs to be rebuilt per visitor, so we create one of each and reuse them for all customers and sessions.

The agent's tool list names `agent_toolset_20260401`. Despite the date-like suffix, this string is the API identifier of the built-in toolset and is not a model alias. The release of a newer model is therefore no reason to edit it.

**Per-customer objects.** Preferences go in a *memory store*, a named, workspace-scoped container of text files. We follow the typical production pattern of one store for each end user. The link between our user IDs and the store IDs is ours to keep, so it goes in our own database.

**Application access.** The agent is not the only party that can touch a store. Our backend can read and write the same files over the REST API, and we plan three uses:

1. Seed a new customer's store with facts we already hold.
2. Audit the notes that the agent has written.
3. Export the contents to our own systems.